**We have our own job queue that handles retries. How do I stop the Claude SDK from retrying on top of it?**

Set the client's retry count to `0`, which turns retries off. Out of the box, a Claude SDK client retries a failed request up to two times, so each call from your queue could become three attempts in total. The setting's name depends on the language:

| SDK | Setting |
| --- | --- |
| Python | `max_retries` |
| TypeScript, PHP | `maxRetries` |
| Java | `.maxRetries()` |
| C# | `MaxRetries` |
| Go | `option.WithMaxRetries()` |
| Rust | `.max_retries()` |

The same setting takes a higher number if you ever want more attempts. Once your queue owns retrying, have it follow the `x-should-retry` and `retry-after` response headers.